Thirty-one days is the longest range that the legacy Claude Enterprise token usage report, `GET /v1/organizations/analytics/usage_report`, accepts. A caller that gives only the start, `starting_at`, gets a range that stops 31 days later or at the present moment, whichever comes first. To stop at a chosen point, such as after one week, the caller sets the optional `ending_at` parameter, an exclusive boundary whose own instant is not part of the range.

```http
GET /v1/organizations/analytics/usage_report?starting_at=2026-03-01T00:00:00Z&ending_at=2026-03-08T00:00:00Z
```